Covered Models are Claude models with a data retention requirement, and that requirement applies on Amazon Bedrock as well as on Claude Platform on AWS. Picking one of the two platforms over the other does not remove it. On Claude Platform on AWS, Covered Models, including Claude Opus 5.6, require 30-day data retention unless the organization qualifies to use them under Zero Data Retention (ZDR). The Anthropic account representative can say whether an organization qualifies.